**We already use Grafana Cloud. Can the Claude add-ins for Excel, PowerPoint, Word, and Outlook send telemetry straight to its OTLP endpoint?**

Generally not. Claude for M365 exports from each user's browser, which requires the endpoint to answer a CORS preflight. Managed OTLP ingest endpoints such as Grafana Cloud are designed for server-to-server export and generally don't answer those preflights. Run your own OpenTelemetry Collector instead, configure the `cors` block on its OTLP HTTP receiver, point the add-in at it, and have it forward to your backend. Your collector then makes the authenticated call to the backend. That arrangement means no credential needs to sit in the export headers, which reach the browser of every signed-in user.